**Decision guide: where should a scheduled repository review run?**

Claude offers three ways to review a repository on a recurring schedule. They differ mainly in who operates the scheduler and the environment. The status notes below are as of August 26, 2026, the publication date of the Claude Cookbook recipe "Build a scheduled repository reviewer."

*Choose Claude Code routines* if you are a solo developer who wants your own GitHub repositories reviewed on a schedule. You set up a prompt, the repositories and connectors one time, and Claude runs the routine on managed infrastructure. Routines were in research preview and ran on Claude subscription plans.

*Choose Managed Agents* if you want managed hosting that you configure through the Claude API. The service hosts both the agent loop and its workspace, and a scheduled deployment starts a session on the cron cadence that you define. Managed Agents was in beta. The repository being reviewed enters the hosted session workspace.

*Choose the Claude Agent SDK recipe* if you want to run the scheduler and the review environment yourself. It builds an unattended, read-only Python agent that sweeps the repository on your schedule and answers with a schema-validated verdict and findings for a program to read. It suits a recurring review that remembers its previous pass, for example a dependency audit or a docs-freshness sweep. Claude Code supplies the read tools, permission rules and resumable sessions, while the scheduling stays with you.

The first question to settle is whether you want to run the scheduler and infrastructure at all. If not, one of the two managed options may fit better.